**CI renders the MCP tunnel chart with `helm template` and applies the YAML. Is there any way that pipeline could clobber a tunnel left over from the research preview?**

Yes, if the install name it targets belongs to a research preview install on chart 2. For MCP tunnels in Claude Enterprise, Helm chart 3 must never be deployed over such an install. Applied `helm template` output has no safeguard against this, and Argo CD has none either, so chart 3 would replace the old install.

Before you prepare the Helm upgrade, compare the install you are naming with the earlier MCP tunnel versions. If it runs chart 2, leave its chart unchanged and set up a new tunnel beside it, using the name `mcp-tunnel-3` for the new install only.